**How to keep separate upstream allowlists for a laptop and a cluster**

One `upstream.allowed_ips` list rarely suits both places where an MCP tunnel proxy runs. MCP tunnels on Claude Platform are in research preview. The proxy is the component that dials your upstream MCP servers, and `upstream.allowed_ips` in `config/mcp-proxy.yaml` is the list of CIDRs it may dial.

**The rule behind both versions.** A list that you write overrides the default. If it holds only one new CIDR, then `10.0.0.0/8`, `172.16.0.0/12` and `192.168.0.0/16` are no longer allowed. Every private range that an upstream server still uses must be spelled out.

**Laptop version.** To test against a server on loopback while keeping private addresses reachable, name all four ranges:

```yaml
upstream:
  allowed_ips:
    - 10.0.0.0/8
    - 172.16.0.0/12
    - 192.168.0.0/16
    - 127.0.0.0/8       # loopback, for local testing only
```

**Cluster version.**

1. Remove `127.0.0.0/8`, which exists for local testing only.
2. Check where the cluster places its Services, because certain managed Kubernetes distributions use a Service CIDR outside RFC1918:

   ```bash
   kubectl get svc kubernetes -n default -o jsonpath='{.spec.clusterIP}'
   ```

3. If the printed address is not private, look up the cluster's Service CIDR and add it to the list. Without it, the proxy fails IP validation for upstream hostnames that resolve into that range.
4. Keep each private range in which another upstream server lives.

If every upstream server resolves inside RFC1918, the cluster needs no `allowed_ips` entry, since the default already permits those three ranges.